Covered Models is a designation that applies to both Claude Fable 5.2 and Claude Mythos 5.2. The two models require 30-day data retention, the same requirement that Claude Fable 5.1 and Claude Mythos 5.1 carry. On the Claude API, a request to either 5.2 model fails when it comes from an organization or workspace that doesn't have 30-day retention.